What a contracts team says it accepts can differ from what it signs, and Anthropic's commercial-legal plugin writes that gap down. The template's example reads: "Stated standard is a 12-month cap. 3 of 5 reviewed agreements closed at 24 months. Treating 24 months as an acceptable fallback." Such a note accompanies four fields for clauses like limitation of liability: standard position, acceptable fallbacks drawn from signed agreements, hard nos under "Never accept," and accepted carveouts. Four lists (Preferred, Acceptable, Escalate, Never) replace these fields for governing law and venue. All of it lives in the practice profile's playbook.